**After updating, Claude Desktop asked me to approve our Foundry resource, and it quit when I said no. My coworker never saw the prompt. Bug?**

That is intended. In third-party (3P) deployments, Claude Desktop v2.2553.0 (2026-09-17) changed `inferenceFoundryResource`, the Foundry resource name. If the value arrives from a bootstrap URL that you configured yourself, in Settings or a local configuration file, you are asked to approve it before it takes effect, and declining quits the app. The resource name is required, so each such Foundry install prompts once after updating. No prompt ever appears for values delivered through device management, or by a bootstrap URL that device management set or that `trustBootstrapDelivery: true` covers, which may describe your coworker's machine.